**Create Plugin and Get Plugin (Claude API)**

Create Plugin is the Claude API's beta Organization endpoint for making a new organization-owned Plugin. One request produces both the Plugin and its first version, which is supplied by uploading that version's files. Get Plugin, a separate GET call, retrieves a Plugin once its ID is known.

```
POST /v1/organizations/plugins
GET  /v1/organizations/plugins/{plugin_id}
```